**Leaving the claude.ai session link out of commits and PRs**

Commits and pull requests that come from Claude Code web sessions or Remote Control sessions can carry a link to the claude.ai session. A user who wants those commits and PRs without the link has had a setting for it since June 19, 2026, when Claude Code 2.1.183 shipped. That setting is named `attribution.sessionUrl`.